Anthropic's guide "Zero Trust for AI Agents" holds that agentic AI introduces capabilities that existing security models were not designed to address. Its reasoning rests on a contrast in how the two kinds of software run. Traditional software executes predefined logic. Agentic AI systems operate differently, carrying out multi-step operations with varying degrees of autonomy, and the guide traces several new security considerations to that shift.